**Compiler can't find `OpenTelemetryContentMode` or `TraceContextPropagator`**

*I imported `Anthropic` and `OpenTelemetry` and figured that covered tracing for my Claude calls in C#. Where do these two types live?*

They live in namespaces that you haven't imported yet. `OpenTelemetryContentMode` comes from `Anthropic.Core`, and `TraceContextPropagator` comes from `OpenTelemetry.Context.Propagation`, along with `PropagationContext`. OpenTelemetry tracing code for the Anthropic C# SDK draws on six namespaces in total:

```csharp
using Anthropic;
using Anthropic.Core;                      // OpenTelemetryContentMode
using System.Diagnostics;                  // ActivitySource, Activity
using OpenTelemetry;
using OpenTelemetry.Context.Propagation;   // TraceContextPropagator, PropagationContext
using OpenTelemetry.Trace;
```

`System.Diagnostics` supplies `ActivitySource` and `Activity`, which you use when you start your own spans around SDK calls or read the active span.